**Who invoked a browser tool call in the Claude Messages API**

A browser tool call in the Claude Messages API comes either directly from the model or from a server tool acting on the model's behalf. Each browser tool use block, for example `BrowserLeftMouseDownToolUseBlock` or `BrowserLeftClickDragToolUseBlock`, records which of those two parties was responsible. The information sits in the block's `caller` field, whose type is `ToolUseCaller`:

```
caller: ToolUseCaller
```